**A support agent whose ticket notes are evaluated before they run**

For a support agent in Claude Managed Agents, a beta product, you may want the server to allow, deny, or ask about every ticket note. In Python, define the custom tool with `"permission_policy": {"type": "auto"}` and a description of what it changes:

```python
note_tool = {
    "type": "custom",
    "name": "add_ticket_note",
    "description": "Add an internal note to one support ticket and return the note ID.",
    "input_schema": {
        "type": "object",
        "properties": {
            "ticket_id": {"type": "string", "description": "The ticket ID"},
            "note": {"type": "string", "description": "The text of the note"},
        },
        "required": ["ticket_id", "note"],
    },
    "permission_policy": {"type": "auto"},
}

agent = client.beta.agents.create(
    name="Support Agent", model="claude-opus-5-6", tools=[note_tool]
)
```

Check each call's `evaluated_permission` before your code runs the tool. The definition reaches the platform through `client.beta.agents.create`.